An elevator maintenance firm's security lead proposes approving the agent platform once and waving through anything that it signs. His reasoning is that only the platform team can configure agents.

In a self-hosted Claude Managed Agents deployment, the deployment's users create agents, and they choose the MCP server (the tool server), the scope, and the tenant (`aud_tenant`). A properly signed workload authorization grant, the JWT that the deployment trades for an access token, can therefore ask for things that the firm never intended to allow.

The authorization server makes every check on each request. Besides the signature, `typ`, `aud`, `exp`, `jti`, and the `iss` plus `agent_id` pair, it asks two permission questions. Can this agent use the MCP server in `resource`? Can it have what `scope` requests, or the server's default when `scope` is absent? An inspection-notes agent that isn't allowed the dispatch server gets no token for it.